The Model Context Protocol (MCP), as the plugin-dev mcp-integration skill describes it, lets Claude Code plugins integrate with external services and APIs through structured tool access, so that a service's capabilities appear as tools within Claude Code. The skill lists four key capabilities: connecting to external services such as databases, APIs and file systems; providing 10+ related tools from a single service; handling OAuth and complex authentication flows; and bundling MCP servers with plugins for automatic setup.